A procurement specialist at an engineering consultancy negotiated reduced pricing last year. On Monday, a developer tells her that he plans to start sending Claude traffic through Google Cloud that afternoon, using the service that Anthropic operates, and that they can sort out the pricing later.

The order should be reversed. Anthropic advises customers with an existing discount to contact their Anthropic or Google Cloud account executive before getting started with Claude Models on Google Cloud (Anthropic managed), to ensure that the discounts are applied correctly. The reason is that discounts cannot be applied retroactively to usage, so fixing the pricing afterward would not cover traffic already sent. She should reach either account executive first, and the developer should begin after that. Anthropic gave this advice on October 22, 2026, in announcing the offering's general availability.